**Example 1 of tres-data-collection-commit: first-time onboarding**

The first illustrative example in tres-data-collection-commit, a skill of the TRES Finance plugin, is titled "First-time onboarding, all wallets, full data." A user says, "I just uploaded my wallets. Collect the data," chooses full collection for all wallets, and confirms. Claude then starts the Commit (the TRES data-collection job) with no wallet IDs in the call:

```
triggerCommit(balancesOnly: false)
```

Setting `balancesOnly` to `false` requests both transactions and balances. After reporting that the commit was triggered, Claude closes with a suggestion: "Next step: once collection finishes, run balance validation."